# claude-desktop-buddy: Questions and Answers on Connection and Controls

claude-desktop-buddy is Anthropic's example desk pet, a small ESP32 stick that connects to the Claude desktop app.

**What does the connection carry, and is it supported?**
Claude for macOS and Windows can connect Claude Cowork and Claude Code to maker devices over BLE (Bluetooth Low Energy), letting hardware display permission prompts, recent messages and other interactions. The API is aimed at makers and developers, requires developer mode and is not an officially supported product feature.

**Where is pairing done?**
First enable Help → Troubleshooting → Enable Developer Mode. Then open Developer → Open Hardware Buddy…, click Connect and choose the device from the list. Grant the Bluetooth permission that macOS requests on the first connection. From then on the bridge auto-reconnects whenever app and device are both awake.

**Why is the stick missing from the list?**
The README gives two checks. Wake the stick with any button press, and verify in its settings menu that bluetooth is on.

**Why did the display go dark?**
It powers off after 30 seconds of no interaction, except while an approval prompt is showing. A short press of the left Power button also toggles it off, and a hold of roughly 6 seconds is a hard power off. Any button press wakes the screen.

**Which button answers a prompt?**
A (front) approves and B (right) denies. Outside a prompt, A goes to the next screen, while B scrolls the transcript on the normal screen or turns the page on Pet and Info. Holding A opens the menu.

**Does moving the stick do anything?**
A shake makes the pet dizzy, and laying it face-down starts a nap that refills energy.